A cloud engineer's team uses Claude Code through Amazon Bedrock, and she has been asked to pick which Bedrock service tier their requests use rather than leave it unspecified.

Claude Code 2.1.122 added an environment variable for that choice, `ANTHROPIC_BEDROCK_SERVICE_TIER`. It accepts one of three tiers: `default`, `flex` or `priority`. Claude Code sends the chosen value to Bedrock as the `X-Amzn-Bedrock-Service-Tier` header.

To select the priority tier, she sets:

```bash
ANTHROPIC_BEDROCK_SERVICE_TIER=priority
```

Replacing `priority` with `flex` or `default` selects those tiers instead. Because the variable arrived in 2.1.122, the team's installations need to be on that version or newer for the header to be sent.